A technical writer is documenting how tools for AI desktop control changed over time and wants to try old and new definitions without installing several projects. He also worries about pairing a model with the wrong one.

The Anthropic Computer Use Demo, in the anthropics/claude-quickstarts repository, supports every dated version of the Anthropic-defined computer use tools, the tools through which Claude acts on a desktop. The version is selectable in the app's sidebar, and the sidebar defaults to the version matching the selected model. He can therefore pick a model and accept the default, or choose another version in the sidebar. A model supports either the `computer_toolset_20260801` toolset or the earlier dated versions it was trained with, so any manual choice should be checked against the computer use documentation.